An install count of 7M+ on the Google Workspace Marketplace is claimed for GPT for Sheets – Autosheet, a product of the Talarian team. The same team builds a plugin that lets Claude run a spreadsheet agent in Google Sheets, and new accounts for it begin with free trial credits. That plugin is Autosheet, and its Claude marketplace listing is where the install figure is given.